**Bucket or account hosts on a storage provider's domain**

A bucket or account host on a storage provider's domain can be submitted as a file host for a Claude connector's file transfers, which use an experimental MCP extension. The developer enters the exact host name in the developer portal, and a reviewer can ask them to confirm that the host is theirs. If the portal refuses the host, the files should be served from a host on the developer's own domain.